**Claude wants permission before showing an MCP App. Which option do I click?**

An MCP App is interactive UI, such as a chart or a map, that an MCP server renders inside a Claude conversation. If Claude asks for permission to display one, for example while you try an example server in Claude Desktop, you have two ways to approve it. Click **Allow once** to let it display, or click **Always allow** when the app comes from a server you trust. Keep **Always allow** for trusted servers only. After you approve, the MCP App renders inline in the conversation.